**Q: Hi all! I'm building my own little MCP server and changing its setup every few hours. It also uses my personal credentials. How should I add it to Claude Code so none of this lands in our repo?**

Use local scope, the default for `claude mcp add`. In Claude Code, local scope suits three kinds of MCP (Model Context Protocol) server: personal development servers, experimental configurations, and servers whose credentials you want kept out of version control. Yours matches all three. The entry is written to `~/.claude.json` under your project's path, loads only in that project, and remains private to you. Project scope would be the wrong fit, because it writes to a `.mcp.json` file meant to be checked in.